**Double-tapping Option clashes with another tool I use. Am I stuck with it for Claude's pop-up on Mac?**

No, that's only the default. The pop-up is quick entry in Claude Desktop on Mac, and the key that opens it is controlled by the **Quick access shortcut** setting, which has three options:

- Double-tap Option (the default)
- Option + Space
- A custom keyboard shortcut

To change it, open Claude Desktop and go to **Settings > Desktop app**, or to **Settings > System** under **This computer** if you have the older Settings layout. Pick Option + Space, or define a custom shortcut that your other applications don't use.